After a brainstorming call, a UX designer wants to work with the shared drawing board from her session using the Zoom plugin for Claude. She expects it to be available on the same connection that searches meetings and lists recordings.

It is a different connection. The Zoom MCP endpoint and the Zoom Whiteboard MCP endpoint are separate, and the main server's tools are `get_meeting_assets`, `search_meetings`, `get_recording_resource` and `recordings_list`. Because Whiteboard is its own MCP surface, the plugin's `zoom-mcp` skill routes Whiteboard-specific requests to the dedicated `zoom-mcp/whiteboard` skill, found at `whiteboard/SKILL.md`. The plugin's README also lists a separate token variable for it:

```bash
export ZOOM_WHITEBOARD_MCP_ACCESS_TOKEN="your_zoom_user_oauth_access_token"
```